**Can Claude fix its own bad arguments, or do I fail the whole turn?**

*Chatty version: manual Python loop, eager streaming, and sometimes my validator rejects the input.*

Claude can retry, provided you hold the `tool_use` block. That's the case in a manual loop after `get_final_message()` (`finalMessage()` in TypeScript) or with raw SSE. Don't run the tool. Return the raw input as an error result:

```python
result = {
    "type": "tool_result",
    "tool_use_id": tool_use_id,
    "is_error": True,
    "content": json.dumps({"INVALID_JSON": raw_input}),
}
```

On the wire, `content` looks like `"{\"INVALID_JSON\": \"<the unparseable input you received>\"}"`. Serialize that wrapper with a JSON library, never by concatenating strings, so quotes in the bad input are escaped. If the SDK raised before the block completed, no ID exists, and you re-issue the request.